The migration checklist at a crop-advisory company has one open item: its weather-and-pest briefing agents browsed the internet on the hosted Claude Managed Agents service, and they should keep doing so on the company's own server next month.

That ability does not carry over on its own. On self-hosted Claude Managed Agents, `web_search` and `web_fetch` are off by default, so the moved agents have web access only after the operator turns the tools on in the settings file and applies the change:

```yaml
web_tools:
  enabled: true
```

First, the inference provider must support the tools, and any model gateway must forward both tool definitions unchanged. After that, each agent's own web search and web fetch restrictions determine what it can read, as on the hosted service. Queries and URLs can carry session text to the provider's search service and to the sites read.